**Design note: session location and the `availableModels` allowlist**

Several kinds of session can be launched from the Claude Desktop app, and they do not all execute on the user's computer. For `availableModels`, the Claude Code setting that limits which models users can select, the place of execution largely determines what gets checked. Server-managed settings below means settings from the claude.ai admin console.

**On a remote host over SSH.** The Desktop app's Code tab hosts SSH sessions, which run on the remote machine and take their managed settings file from it. Administrators should place the file on that host, and should remember that a higher-ranked source such as server-managed settings can take priority over it.

**In a cloud session.** Checks occur at two moments. At the start, provided the list in server-managed settings is non-empty, the server refuses to open a session on an excluded model, whether the request comes from the Desktop app or from claude.ai/code. Later, an attempt to switch the running session to an excluded model is rejected.

**In Cowork on a Team plan.** Cowork is the Desktop app's agentic-work tab. Its picker normally hides or greys out unlisted models for local and remote sessions alike. Only remote sessions add a server check that rejects an unlisted pick. For a Cowork session on the user's machine, the server-managed list isn't enforced beyond the picker.

An administrator auditing coverage should keep display and enforcement apart. Claude Code's own pickers on claude.ai and in the Desktop app also hide or grey out excluded models as a convenience, and that state enforces nothing.